**I started a `/loop` in Claude Code, closed my terminal and went to lunch. Nothing ran. I thought it worked like system cron?**

It doesn't. `/loop` creates session-scoped scheduled tasks, and those fire only while Claude Code is running and idle. Once you close the terminal or let the session exit, they stop firing.

To keep a loop alive without a terminal, background the session. Your `/loop` tasks carry over to a background session, which continues running with no terminal open. It still runs on your machine, so the machine has to stay on. For scheduling that survives independently of any session, use a cloud scheduled task, a Desktop scheduled task or GitHub Actions.